Being right whenever it says "solved" matters more to Anthropic's math-olympiad skill than coverage of problems. That measure is conditional accuracy, and it is what the skill sets out to optimize. Accordingly, a problem that Claude cannot solve ends with the verdict "no confident solution" along with whatever partial results were obtained. The skill, available in the claude-plugins-official repository, names this behavior calibrated abstention.